The `docx-js.md` tutorial in the resume-generator demo of anthropics/claude-agent-sdk-demos sets basic text rules for the `docx` JavaScript library. Never use `\n` for line breaks; give each line its own Paragraph. Always place `TextRun` objects in a Paragraph's `children`, never a text property directly on the Paragraph. Always set a default font with `styles.default.document.run.font`, with Arial recommended, and use custom styles for visual hierarchy.

```javascript
const doc = new Document({
  styles: { default: { document: { run: { font: "Arial", size: 24 } } } },
  sections: [{ children: [
    new Paragraph({ children: [new TextRun("Line 1")] }),
    new Paragraph({ children: [new TextRun("Line 2")] })
  ] }]
});
```